**Q: I'm about to create my first Bundle with the Claude Tag API. What does it give Claude access to straight away, and is there a cap on how many we can have?**

It gives no access at first. A Claude Tag Bundle can grant Plugins, GitHub repositories, credentials and domains, but one made with Create Bundle in the beta API (`POST /v1/organizations/claude_tag/bundles`) grants nothing and is not attached to anything. Separate endpoints such as Update Bundle Plugins and Update Bundle Repositories set its Plugins and repositories. There is a cap: the create request returns 400 if the organization already has 400 or more Bundles.